The `controller` property on a stream from the Anthropic TypeScript SDK has an `abort()` method that cancels a streaming Claude API response. Given a `stream` obtained from `await client.messages.create({ ..., stream: true })`, the call is:

```typescript
stream.controller.abort();
```

Code that is already iterating over the events has a second option, since a `break` out of the `for await` loop cancels the stream as well.